Players of a crossword hint app can open a panel that shows Claude's reasoning. A line of gibberish keeps appearing at the bottom, because the developer pastes every fragment of the block into the panel.

A thinking block in a streamed Claude Messages API response uses two delta types. The `thinking_delta` events carry the text of the block's `thinking` field. Just before `content_block_stop`, a `signature_delta` event follows:

```sse
event: content_block_delta
data: {"type": "content_block_delta", "index": 0, "delta": {"type": "signature_delta", "signature": "EqQBCgIYAhIM1gbcDa9GJwZA2b3hGgxBdjrkzLoky3dl1pkiMOYds..."}}
```

The gibberish is that `signature`, which the API uses to verify the block's integrity. The fix is to branch on `delta.type`: append `delta.thinking` to the panel for `thinking_delta`, and keep `delta.signature` out of the display. What text the thinking deltas hold depends on the thinking display setting.